**Still prompted after a hook says "allow"**

*My Claude Code hook returns "allow", yet certain calls still ask me for permission. Which ones can't it silence?*

There are four kinds of call for which an `"allow"` from a hook in a settings file or a plugin's `hooks/hooks.json` can't suppress the Claude Code permission prompt:

- Reads from network paths.
- MCP tools that are marked `requiresUserInteraction`.
- Calls to tools that an Agent SDK app marks `always_ask`, unless the permission mode approves the call.
- Connector tools that your organization set to `ask`, in sessions where that setting reaches Claude Code.

If the call that interrupted you belongs to one of these groups, the prompt is expected behavior and doesn't indicate a bug in your hook.